License tier policies, the list of ship-blocker licenses and how often new dependencies get reviewed are open source settings that Anthropic's ip-legal plugin keeps under the profile heading OSS review. Search vendors, confidence thresholds for clearance and the format of freedom-to-operate opinions sit under another heading, Clearance and FTO. Claude lists both headings, each with a summary of its current value, when a user runs the `/ip-legal:customize` skill from the claude-for-legal GitHub repository.